**Q: How do I prove the bucket attach really worked? The bucket lives in my customer's cloud account, not mine.**

Split the check between the two of you. Before any real traffic goes to a customer-linked Enterprise Frontier Safeguards (EFS) workspace on Claude Platform, send test requests through that workspace with the customer's user profile ID. The aim is to confirm that the attach took effect and that objects arrive.

Your customer then checks their own bucket for the new objects. On Google Cloud Storage, they look in the customer's own folders. New objects can take a while to appear on either Amazon S3 or Google Cloud Storage, so allow for that. Once verified, send their requests through the linked workspace with the user profile ID on every request.